To work out which AWS route to Claude an integration uses, look at who handles its inference data. Where AWS is the data processor, Anthropic keeps no inference inputs or outputs, and Anthropic's Zero Data Retention program is inapplicable, the platform is Amazon Bedrock. Where Anthropic processes that data as an independent data processor, it is Claude Platform on AWS. Neither route escapes the data retention requirement attached to Covered Models such as Claude Opus 5.6, since it holds on both.